# Worked example: a maintainer's expectations of the MCP Registry

Dana maintains a publicly available Model Context Protocol (MCP) server for weather data and wants more people to find it. She writes down four expectations of the official MCP Registry and checks each against what the MCP Registry Working Group, which builds and maintains the registry, takes on.

**"People and tools will be able to find my server."** This matches the registry's mission. It is an open catalog and API for publicly available MCP servers, built so that clients, end users, and sub-registries (which pass server metadata along further) can discover, evaluate, and install them with confidence.

**"There is a way to establish who is publishing."** Publishing and trust are in scope. The authentication flows are GitHub OAuth, GitHub OIDC, and DNS/HTTP verification, and namespace ownership is handled in the same area of work. Moderation tooling and community-driven flagging also belong there, so Dana's entry would sit in a catalog with means for moderation and flagging.

**"The registry will tell users that my weather server beats the alternatives."** This expectation fails. The Working Group does not rank MCP server implementations or choose between them on behalf of clients or end users. That judgment stays with the people and clients doing the evaluating.

**"I can upload my binary there."** This one fails too. The registry catalogs metadata and does not host, distribute, or execute server code or binaries, so Dana needs another place for them.